**Q: My cleanup script needs to delete old Claude Tag Bundles. Which endpoint does that? Also, who on our side can make new ones?**

No endpoint does it. Deleting a Bundle, the named set of access that Claude uses in Slack, is possible only in claude.ai, so a script built on the Claude Tag API can't remove one. What the script can do is detach a Bundle from a channel or workspace, which removes that single attachment. As for new Bundles, organization owners and Claude Tag admins can create them in claude.ai, and those same roles delete them there. The Claude Tag API is in beta and limited to Claude Enterprise organizations.